**Q: My MCP server answers `resources/templates/list` with just a `resourceTemplates` array in the result. I figured that was enough for version 2026-07-28. Am I missing anything?**

You are missing three required fields. In the Model Context Protocol 2026-07-28 schema, the result type is `ListResourceTemplatesResult`, and it requires `resultType`, `ttlMs` and `cacheScope` in addition to `resourceTemplates`, an array of `ResourceTemplate` objects:

```ts
interface ListResourceTemplatesResult {
  _meta?: ResultMetaObject;
  resultType: string;
  nextCursor?: string;
  ttlMs: number;
  cacheScope: "public" | "private";
  resourceTemplates: ResourceTemplate[];
  [key: string]: unknown;
}
```

`resultType` tells the client how to parse the result, `ttlMs` is the caching hint in milliseconds, and `cacheScope` gives the intended scope of the cache. Only `nextCursor` (a pagination token) and `_meta` are optional. Additional keys are allowed.